**Matching live Zapier actions to the approved scope**

Someone who agreed to read-only lead pulls must not be left with a working delete action nobody mentioned. Because enabling on Zapier can switch on more than was requested, the build-connector skill in Anthropic's small-business plugin trims the result each time until the delivered list equals the approved scope. The sequence has three calls: turn the action on with `enable_zapier_action`, check what is really live with `inspect_zapier_actions`, and remove each action outside the scope with `disable_zapier_action`.